**Test job finished, but Claude's previous reply had no content**

Job 12 was answered with `status: "running"`, Claude replied with nothing, and now the outcome is ready. Your earlier `user` message still ends the conversation, so the final result takes the running block's place there:

```json
{"role": "user", "content": [{"type": "tool_result", "tool_use_id": "toolu_01", "content": "Job 12: 227 passed, 1 failed: test_login"}]}
```

Had that message held more blocks, they would stay unchanged. That includes a result for a `wait` call, which tells Claude how the wait ended and is kept even next to a new result. This is how async tools on the Claude Messages API handle a response that you leave out of `messages`.